An apartment-hunting assistant built on `claude-opus-5-5` browses rental listings, and its developer wants to hand back each unit's rent and size in a custom structured block alongside the click results.

The browser use tool (`browser_toolset_20260801`, a client toolset whose calls your application executes) leaves no room for that. The `tool_result` for a member, meaning one individual action such as `left_click` or `read_page`, may hold only `text`, `image`, and `browser_state` content blocks. Rent and size therefore go back as text, and a picture of the listing goes back as an image.

Four members have a tighter rule. When Claude opens a second listing with `new_tab`, or calls `list_tabs`, `switch_tab`, or `close_tab`, the result is exactly one `browser_state` block. No text note and no screenshot may accompany it.